Rising frequency combined with a falling click-through rate (CTR) marks an ad that needs fresh creative. Finding such ads on LinkedIn, TikTok, Meta and any other connected ad platform is the job of one skill in the Supermetrics Ads & Marketing Analytics plugin for Claude. Its listing describes it as a creative fatigue check that does analysis only, and names it `ad-fatigue`.